`/web-setup` is a command in the Claude Code CLI that connects GitHub for Claude Code cloud sessions, which run Claude Code on cloud infrastructure, Anthropic-managed by default. It lets people who already use the GitHub CLI (`gh`) make that connection from the terminal rather than through the browser. The command requires the Claude Code CLI. On Team and Enterprise plans it has one more precondition: `/web-setup` becomes available only after an Owner of the Claude organization turns on Quick setup.

```text
/web-setup
```